**I run operations, not engineering, and I'm struggling to frame the payoff from AI for my kind of work. How was DoorDash thinking about it?**

DoorDash co-founder and CTO Andy Fang described two angles in his Office Hours interview with Boris Cherny. The first is raising the baseline: how much time AI saves the average person on tasks that everybody needs to do. The second works per department or domain, by identifying particular workflows to automate so the department runs significantly more efficiently. Fang thought the second approach might end up being more impactful. He also said that DoorDash was so early with knowledge work that it was still in an exploration phase at the time.